Web search, a server-side tool on the Claude API, is priced at $10 USD per 1,000 searches. That fee is separate from tokens: the content a search generates is still charged at standard token costs. A search is one use whether it brings back a single result or many. When a search fails with an error, it is left off the bill. For example, 3,000 attempts of which 200 end in errors produce 2,800 billed searches, or $28 before token charges.